Supplier quotes that a connector returned to Claude look oddly brief in a restaurant group's purchasing digest: a path, a few lines, nothing more. The developer's code keeps only the opening part of each tool result.

This pattern appears in organizations where Claude can save a connector result to a file. In a Compliance API remote session transcript, available on Claude Enterprise, the `tool_result` block then holds the file's path and a short preview. It ends with one or more `text` entries, each made of the line `[Text from file <path>]` followed by saved text.

The digest should read the block to its end and gather every such entry, not just the first. It also needs a fallback to the path and preview, because the entries can be missing, for example when the result was too long to show in the conversation.